# Questions and Answers: The Components of Pitch Agent

**What does the Pitch Agent plugin contain?**
Its listing on the Claude marketplace names seven components. They are 3-statement-model, audit-xls, comps-analysis, dcf-model, deck-refresh, ib-check-deck and pitch-agent.

**Which component fills in a financial model template?**
That is 3-statement-model. The listing says to use it when asked to fill out model templates. It completes and populates three-statement templates, so called because they cover the Income Statement, the Balance Sheet and the Cash Flow Statement.

**Can the plugin check a model once it has been filled in?**
Spreadsheet checking belongs to audit-xls, which audits for formula accuracy, errors and common mistakes. Among its financial-model integrity checks is balance sheet balance, which concerns one of the three statements that 3-statement-model populates.

**Does an audit have to cover a whole workbook?**
No. The audit-xls component can be limited to a selected range or a single sheet, or it can take in the entire model.

**Is there a comparable check for presentations?**
Yes, ib-check-deck is listed as an investment banking presentation quality checker. Given a pitch deck or a client-ready presentation, it reviews the consistency of numbers from slide to slide, the alignment between data and narrative, and language polish.